A production manager notices that one part shows no difference between plan and actual, although the line clearly ran. One machine's efficiency score is missing too.

Both are rules of the morning-plant-pulse skill in Anthropic's Claude for Manufacturing plugin. In the `today` key of `pulse_model.json`, the file behind the Operations page, each part's `status` is its label: `comparable`, `not comparable, unit conflict`, `held out` or `no output recorded`. A unit conflict shows no variance, which would explain his part.

OEE (overall equipment effectiveness) has three components: availability, performance and quality. A null component is reported as not computable with its `why_not`, never as 1.0. Separately, a day whose output for a part is an unresolved duplicate is left out of that part's totals for the day, the week (Monday to Sunday, to date) and the month (1st to the day).